Zoom Rooms have five `GET` endpoints under the Dashboards tag of the Zoom Accounts API, according to the Zoom plugin for Claude:

```
/metrics/zoomrooms                      List Zoom Rooms
/metrics/zoomrooms/{zoomroomId}         Get Zoom Rooms details
/metrics/zoomrooms/issues               Get top 25 issues of Zoom Rooms
/metrics/issues/zoomrooms               Get top 25 Zoom Rooms with issues
/metrics/issues/zoomrooms/{zoomroomId}  Get issues of Zoom Rooms
```

The third and fourth paths look alike but differ: one returns the top issues, and the other returns the top rooms that have issues.